Jonas maintains an editor plugin that acts as a Model Context Protocol (MCP) client. His tool calls already send the tool's name in a header, but a request to read a project's config file has no name field in its body, only a URI, and he is unsure what the header should contain.

In the MCP Streamable HTTP transport, revision 2026-07-28, the `Mcp-Name` header is required on `resources/read` requests too, and there it carries the resource URI from `params.uri`. For a body containing `"uri": "file:///projects/myapp/config.json"`, the plugin sends:

```http
Mcp-Method: resources/read
Mcp-Name: file:///projects/myapp/config.json
```

`Mcp-Method` mirrors the JSON-RPC `method` field. If a URI cannot be safely represented as a plain ASCII header value, Jonas's client must send it Base64-encoded in the form `=?base64?{Base64EncodedValue}?=`.